It is evening, and a small general contractor is ready to spend it answering a city's request for proposal (RFP). He hasn't compared the insurance requirement with his own policy.

The proposal-builder skill in Anthropic's Small Business plugin tells Claude to run a go/no-go check, a decision on whether to respond at all, before writing anything. If the owner cannot meet a mandatory qualification such as a license, bonding or an insurance limit, Claude is to say so immediately. The skill's reasoning is that a full response to an RFP the owner is disqualified from is a wasted evening, and small business owners do not have spare evenings. Its example message reads:

```
Go/no-go: This requires a USD 2M umbrella policy and you carry USD 1M. That's
disqualifying unless you can bind additional coverage before the 8th.
Worth checking before I write the rest?
```